`https://api.anthropic.com` is the audience value throughout Anthropic's Workload Identity Federation setup for Google Cloud. The federation rule lists it as `match.audience`. The workload requests it from the metadata server as `audience`, or passes it to `fetch_id_token` in Python. It then appears as the `aud` claim, which you confirm in the decoded token before exchanging it for Claude API access.

```python
AUDIENCE = "https://api.anthropic.com"
request = google.auth.transport.requests.Request()
token = google.oauth2.id_token.fetch_id_token(request, AUDIENCE)
```